# Turning a territory review request into a Claude skill: questions and answers

**What is worth saving?**
Save a request that already built a good deck. A strong territory review request, sent in a Claude sales project, names the meeting and audience, and the format, such as nine editable slides with at most one chart each and titles that state the point. It names the sources: Salesforce open-pipeline, closed-won and closed-lost reports, last quarter's deck and the stage definitions. It also asks for the report and pull date in every footer, a final assumptions slide, and on-slide notes for missing figures or changed forecast categories.

**How do I save it?**
A skill is a saved set of instructions for one task. In the chat where you built the deck, send a message like this, then save the skill when Claude finishes:

```
Save the way we built this deck as a skill named territory-review. It should
ask which quarter to cover, use the same Salesforce reports and stage
definitions, cite the report and its pull date in every footer, and end with
a slide of assumptions.
```

If skills are off for you, keep your first message and send it again instead.

**How do I know it works?**
Test it once. Start a new chat in the project, type `/territory-review`, name the same quarter, and compare the two decks. Next quarter, type the command in the project and name the new quarter.

**Can colleagues use it?**
On Team and Enterprise plans they can, unless skill sharing is off for your organization. Each person turns the shared skill on before first use, runs it on their own territory, and gets a deck in the same format.